Not knowing the answer to a customer's product question calls for an honest admission, a commitment to find out and a timeline for doing so. When the answer is known, it goes first in the reply, supported by links to relevant documentation and, if needed, an offer to connect the customer with the right resource. Anthropic's customer-support plugin prescribes this approach in `/draft-response`, its skill for drafting customer-facing messages.